A Claude reply can be truncated because it used up the token limit that the request allowed. The Messages API marks this case by setting the response's `stop_reason` field to `"max_tokens"`, the same name as the request parameter that sets the limit. To get the rest, an application either sends the request with a higher `max_tokens` value or continues the response. These steps apply when Resumable Messages, a beta feature with separate handling, is not enabled.